Stage drop-off, in the growth-pulse skill of Anthropic's small-business plugin, measures the share of what enters a funnel stage that the stage loses. By default it is green when no single stage loses more than 50%, yellow when one stage loses 50% to 70%, and red when one stage loses more than 70%. The skill's thresholds file says a red result here is "almost always the highest-value finding in the pulse", the pulse being the skill's report.